A craft brewery's inventory agent on Claude Fable 5.1 tidies up as it works: once hops are ordered, the code removes the ordering tool from `tools`. On the brewery's recently opened account, the next request fails with a 400 error.

That request replays a thinking block, the model's reasoning from an earlier turn. As described on September 1, 2026, the API checks on Claude Fable 5.1 that nothing ahead of such a block has changed. An edit to `system`, `tools`, or an earlier message fails the check, and the replay returns a 400 error for accounts that are new on or after August 31, 2026. On Amazon Bedrock and Claude Models on Google Cloud (Google managed), newness goes by the account's first use of any Claude model there.

Leaving `tools`, `system`, and past messages untouched avoids the failure.